**How does a Zoom bot actually get at the meeting audio? I've got it joining but hearing nothing.**

Joining is not enough on its own. The meeting-bots use-case guide in the partner-built Zoom plugin, kept in the anthropics/knowledge-work-plugins repository, has you write a class that subclasses `IZoomSDKAudioRawDataDelegate`. That delegate is the object whose callbacks the Zoom Meeting SDK calls when audio arrives. You then register it through the audio raw data helper, and the guide does this after the bot has joined the meeting:

```cpp
class AudioRawDataDelegate : public IZoomSDKAudioRawDataDelegate {
    // audio callbacks go here
};

auto* pRawDataHelper = GetAudioRawdataHelper();
pRawDataHelper->subscribe(new AudioRawDataDelegate());
```

The same call can be written in one line as `GetAudioRawdataHelper()->subscribe(new AudioRawDataDelegate())`.